A crossword-syndication service is testing a new clue-checking prompt and wants its agent to handle puzzles without starting multi-agent batch jobs until the test is over.

Those jobs are dynamic workflow runs in Claude Managed Agents (beta), and an `agents.update()` turns them off:

```json
{"multiagent": {"type": "multiagent_20261001", "workflows": {"type": "disabled"}}}
```

The setting stays off until a later update turns it on again. Sending `workflows: null` would not do the job, since `null` restores the default and the default is enabled.

One limit affects the test plan. A session copies the setting when it is created, and changing the agent later doesn't change that session. An editor's session opened before the update still has workflows on, so the test has to use sessions created after it.